**Which settings files accept Claude Code's sandbox options for sockets, local ports and Mach services? I'd like to commit them to our repo.**

All four keys under `sandbox.network` share one scope: any settings file, with limits on project and local settings. The keys are:

- `allowUnixSockets`: specific Unix socket paths, on macOS
- `allowAllUnixSockets`: every Unix socket
- `allowLocalBinding`: listening on ports and connecting to localhost, on macOS
- `allowMachLookup`: extra XPC and Mach service names, on macOS

The files are user (`~/.claude/settings.json`), project (`.claude/settings.json`), local (`.claude/settings.local.json`), and managed (deployed by your organization). The limits cover the project and local files, so check them before relying on a value committed to your repository.